Mid-tournament, an esports league's stats assistant stops answering. An Owner, tidying the Claude Enterprise MCP tunnel after a token leak, had just revoked an entry under **Certificates** that one install still relied on.

The entry was a certificate authority (CA). When a CA is revoked, requests fail immediately on any install that still uses it. They keep failing until one of two things happens: an Owner adds the CA again, or the engineer who runs the tunnel stack replaces it.

Which route is open depends on the CA's key. A CA whose key could be exposed must never be added again, so replacement is the only fix in that case. Having the engineer list the CAs in use, and comparing that list with the tunnel's page before revoking, shows the Owner which certificates an install depends on.